**Where the old contents go when Claude Code rebuilds an unreadable plugin file**

If Claude Code had to rebuild its `installed_plugins.json` because the file was entirely unreadable, the previous contents were preserved as of release 2.1.283 (September 25, 2026). They were saved to a neighboring file first, and the rebuild happened afterward. To learn which file holds the saved contents, run the command that names it, `claude plugin list`.